**How Claude's apps load the parts of a plugin**

A Claude plugin is a folder that packages skills, commands, agents, and MCP connectors so that people add them together. Chat on claude.ai, Cowork, and Claude Code can all use a plugin, but they don't all load the same components. For that reason, an author designs for the narrowest app they care about.

Skills and commands are the portable components, because all three apps load them. The one difference concerns commands: chat loads a command as a skill, which Claude applies when it fits the task.

MCP servers behave differently by kind. A remote server, listed in the plugin's `.mcp.json`, shows up under **Connectors** on the plugin's page in chat and Cowork. It works only after the person adds or connects it there and signs in through the server's OAuth flow. Claude Code connects to the same server directly. A local server is one that the app starts as a command. It loads in Claude Code and in Cowork sessions that run on the person's computer, and chat ignores it.

Agents and hooks load in Cowork and Claude Code. Chat skips them and shows no error, with one exception: a conversation with the unified Claude experience, which combines chat and Cowork.

One component has a harsher effect than being skipped. When the plugin folder has a top-level `bin/` directory, claude.ai and Cowork don't install the plugin at all.